**Q: Do I need an invite to sit in on the MCP Progressive Disclosure WG calls? Where's the schedule and the chat?**

No invitation is required, because the meetings of the Model Context Protocol (MCP) Progressive Disclosure Working Group are open to anyone. They are published at meet.modelcontextprotocol.io under the tag `progressive-disclosure-wg`, at https://meet.modelcontextprotocol.io/tag/progressive-disclosure-wg. For chat, join the `#progressive-disclosure-wg` channel on the MCP Contributors Discord. The group, which studies ways to organize MCP primitives such as Tools, Resources, Prompts and Tasks, prefers GitHub Discussions on its repository over prolonged Discord threads, so longer debates belong there.